A new signing key is called for in one case during an upgrade of self-hosted Claude Managed Agents: you rotated the deployment's encryption key at some point because it might have leaked. The replacement has a set place in the sequence, on Kubernetes and Docker Compose alike. It follows the encrypted database backup and comes before the new release is started and migrates the database.